Adding a tax or VAT ID during Claude Console sign-up takes a short sequence of steps. Address information is entered first. If the address is eligible for tax purposes, an optional field for the tax or VAT ID appears, and the ID is typed there. When the ID has been entered correctly, the person creating the organization is able to proceed with the sign-up.